**Which CMEK checklist items cover Claude Models on Google Cloud (Anthropic managed)**

Claude Models on Google Cloud (Anthropic managed) follows two groups of prerequisites for customer-managed encryption keys (CMEK) with Google Cloud KMS. The first is the Claude Platform group, which includes a workspace that retains data. The second is every item tied to no particular product, such as the Compliance API being on. The `roles/claude.admin` IAM role replaces Organization Admin, and the Claude Console is opened from Google Cloud.